Hannah administers an Anthropic organization for a game studio, and she keeps a side spreadsheet explaining what each bot identity is for, since names like `etl-2` tell nobody anything.

The note can live on the identity itself. Create Service Account in the Claude API (`POST /v1/organizations/service_accounts`) creates a named non-human identity called a service account, and its body accepts an optional `description`. This is free text, given as a string or null, and it can be at most 2000 characters long.

```json
{
  "name": "etl-2",
  "description": "Loads match statistics overnight. Owned by the data team."
}
```

Unlike `name`, which is limited to lowercase letters, digits and hyphens, the description can hold ordinary sentences. Hannah can also omit it altogether. The returned `ServiceAccount` object includes a `description` field. The request needs an OAuth access token with the `org:admin` scope.